The Infor plugin is a listing on the Claude marketplace, found at claude.com/marketplace/plugins/infor. Its job is to connect Claude to Infor CloudSuites. The connection starts with Infor M3, and the listing describes the plugin's tracing and corrective-action abilities beginning with that system. The marketplace page offers an Add to Claude button for the plugin.